**Q: I was reading the onboard checklist for Anthropic's Small Business plugin and saw special notes for QuickBooks and HubSpot. Does that mean the plugin favors those two vendors?**

It doesn't. The checklist belongs to the smb-onboard skill in the Small Business plugin (GitHub repository anthropics/knowledge-work-plugins), and it describes those connector-specific setup notes as technical steps one connector needs before its recipe can run. It states plainly, "They are not preferences." A recipe here is the first real run that proves value once a tool is connected. The QuickBooks note covers missing profile information ahead of `cash-flow-snapshot`, and the HubSpot note covers checking that contacts exist ahead of `lead-triage`. The same checklist says the plugin never recommends a vendor inside a category and instead connects what the owner already uses.